Wrong, invented or unhelpful answers from a GoHighLevel AI agent can be found and traced to their cause by looking at how the agent really replies to customers. An agent that has not launched yet can be tried out with sample questions. In MakeBox's AI Agents for GoHighLevel plugin for Claude, both jobs belong to the skill named `review-agent-answers`.